**I run assays at the bench all day and have barely touched a chatbot. I assume Claude Academy's "AI Fluency for Scientists (beta)" is really for computational people?**

That assumption is wrong on both counts. The course is meant for working scientists in the life sciences, and it names three kinds explicitly: bench, computational and clinical. Bench scientists are as much the audience as the people who write analysis code. It also requires no AI experience, so having barely used a chatbot doesn't rule you out. Most lessons are short, hands-on exercises in Claude that take 2 to 7 minutes each, so you pick up the practice as you go.